Before his modelling team adopts a credit-risk add-on for Claude, a quantitative developer at a lending firm wants two questions answered: what comes in the package, and where do the calculations run? He needs both for a short note to his colleagues.

For Pyvar Credit Risk, a plugin in the Claude plugin marketplace on claude.com, the "What's included" part of the listing answers both. The plugin includes a skill named `pyvar-credit-risk`, and that skill runs pyvar's 55 credit-risk functions on the live pyvar.com API. His note can therefore be brief: the component is the `pyvar-credit-risk` skill, the function count is 55, and the functions are run against pyvar's live API at pyvar.com. To get the skill, the team uses the plugin's "Add to Claude" link at https://claude.com/marketplace/plugins/pyvar-credit-risk.